**`"standard"` as a fallback entry value**

`"standard"` pins a server-side fallback attempt to standard speed, whatever fast mode capacity the model has. Server-side fallback is the Claude API's way of passing a refused request to another model, and each named model is an entry. An entry without any `speed` behaves differently on a fast mode request: it gets fast speed where fast mode is available and has room, and standard speed everywhere else.

```json
{"model": "claude-opus-4-8", "speed": "standard"}
```